**Q: I'm writing a routing layer that picks a Claude model per request. Some requests require a tool call. Which models have to be kept off that path?**

Eight models reject forced tool use in the Claude API: Claude Fable 5.1 and 5.2, Claude Mythos 5.1 and 5.2, Claude Opus 5.5 and 5.6, and Claude Sonnet 5.5 and 5.6. "Forced" means a `tool_choice` of `{"type": "any"}` (some tool must be called) or `{"type": "tool", "name": ...}` (the named tool must be called). Either value gets a 400 from those models:

```
tool_choice: type "tool" and "any" are not supported for this model.
```

The values `auto` and `none` are still accepted by all eight. Claude Fable 5 and Claude Opus 5 accept the forcing values, so your router can send forced requests there, or rewrite them to use `auto`.